**Decision guide: does Qdrant Skills match the task?**

Three questions show whether a piece of work falls within the stated scope of Qdrant Skills, the plugin that Qdrant makes and that appears in the Claude plugin marketplace.

**Is the work about Qdrant vector search?**

The plugin consists of agent skills (skills for an AI agent to draw on), and its listing describes them as being for Qdrant vector search, which finds items by comparing numerical vectors. No other search product is named in the description.

**Is the task one of the listed topics?**

A team putting Qdrant into service would look to deployment, and one whose workload is growing would look to scaling. Slow queries point to performance optimization, while poor results point to search quality. Watching a running system belongs under monitoring. The listing also names model migration and version upgrades. The eighth topic is SDK usage, that is, working with Qdrant through a software development kit in application code.

**Is the code in a covered language or platform?**

This question matters when the task involves an SDK. Java, .NET, Go, Rust, TypeScript and Python are the six that the Qdrant Skills listing names. A Go service that calls Qdrant is therefore inside the described coverage, and so is a .NET or Python application. A project in a language outside those six is not mentioned in the plugin's description of SDK usage, although its task may still match one of the other seven topics.

**Where the listing is**

The plugin's marketplace page is claude.com/marketplace/plugins/qdrant-skills, where Qdrant is shown as the maker.